Priya, a mobile developer, asks Claude Code to refactor a screen and watches a countdown tick in the terminal. All it says is `API error`, so she can't tell whether her Wi-Fi or the service is at fault.

What she sees is the Claude Code retry spinner. During a retry, it prints an error label followed by a countdown in the form `retrying in Ns · attempt x/y`. Two causes are named in the label immediately: the network being down, and hitting the plan's usage limit. Most other errors start with the generic `API error` label, and the specific reason appears from the third attempt.

Priya can wait for attempt three to learn the cause. If she had set the retry-count variable `CLAUDE_CODE_MAX_RETRIES` so that fewer than three attempts are allowed, the reason would appear on the final attempt instead.